**Troubleshooting: a Claude Tag Bundle Domain will not delete**

*Symptom.* A call to Delete Bundle Domain, the beta Claude API method at `DELETE /v1/organizations/claude_tag/bundles/{bundle_id}/domains/{domain_id}`, comes back with an error status instead of a confirmation. A Bundle Domain is the entry in a Claude Tag Bundle that allows or blocks requests.

*Where to look first.* Open the response body and read `error.details.error_code`. The method puts its specific code in that field. The HTTP status is not enough on its own, since several codes share one status.

*The status is 400.* Three codes are possible: `bundle_attachment_not_supported`, `bundle_on_call` and `domain_read_only`. If you see `domain_read_only`, the Bundle Domain that you tried to delete is read-only.

*The status is 403.* Expect one of four codes:

- `api_key_scope_missing`
- `claude_tag_writes_not_enabled`
- `compliance_configuration_restricted`
- `organization_level_scoped_api_key_required`

*The status is 409.* This method has a single code for that status, `slack_channel_set_up_settings_conflict`.

*The failure matches none of these.* Like any method in the Claude API, Delete Bundle Domain can also return the general HTTP errors. A response outside the eight codes above may be one of those, so keep the status and the full body when you investigate it.